**`settings`: keep, clear, or blank out**

The `settings` object in the Claude Tag API (beta, for Claude Enterprise organizations) reads absence and `null` differently.

```json
{"settings": {"environment_id": null, "instructions": ""}}
```

Here `null` clears `environment_id`, so the channel or workspace inherits it again, and the blank text clears `instructions`. The four settings that are left out stay unchanged. Clearing with `null` has two exceptions: the reply mode and a restricted pool each follow their own rules.